# Withdrawing an invitation that someone already took

Beatrix coordinates onboarding at a design school's research lab. Her Python script cancels invitations to the lab's Claude Console organization when plans change, and today it failed with a 400.

The person had already accepted. In the Claude Admin API, deleting an accepted invite returns a 400 because that person is now a member. Retrieve the invite first and delete it only when its status is `"pending"`:

```python
if client.beta.organization.invites.retrieve(invite.id).status == "pending":
    client.beta.organization.invites.delete(invite.id)
else:
    print(f"{invite.email} joined the organization, offboard them with users.remove()")
```

Someone who has joined is offboarded with `users.remove()` under `client.beta.organization`. That differs from `workspaces.members.remove()`, which drops a person from one workspace and leaves their organization membership alone. These calls need the Python SDK at `anthropic>=1.1.0` and an admin credential, such as an `org:admin` OAuth token or an Admin API key.